Letting a particular contact message Claude over iMessage means putting that contact on the allowlist, as `/imessage:access allow +15551234567` does for an example phone number. Switching the access mode to allowlist is done separately, with `/imessage:access policy allowlist`. Both are forms of `/imessage:access`, the command through which the iMessage plugin for Claude Code handles pairing, allowlists and policy on macOS.